Customers of a moving-cost estimator receive a single figure from Claude and often distrust it. The developer's first fix was to ask Claude to "show your work" inside the reply and then cut that part out with string matching, which broke whenever the wording changed.

The Claude API has a pattern built for this: streaming thinking summaries. Thinking is the reasoning Claude can do before it answers. With the pattern, a summary of that reasoning streams to the app as it arrives, followed by the answer, so a customer sees how the estimate was reached. The request turns it on with `thinking={"type": "adaptive", "display": "summarized"}`, shown here for `claude-opus-5-6` in the Python SDK's `client.messages.stream`. The summary and the answer come as separate blocks, so no string matching is needed.

Claude can skip thinking on a given request, so some estimates will have no summary.